**Total beginner here. What does a first Python call to Claude on Amazon Bedrock look like with Anthropic's SDK?**

Use the `AnthropicBedrock` client from the `anthropic` package. This example calls Claude Opus 4.6 on the `bedrock-runtime` endpoint:

```python
from anthropic import AnthropicBedrock

client = AnthropicBedrock(
    aws_access_key="<access key>",
    aws_secret_key="<secret key>",
    aws_session_token="<session_token>",
    aws_region="us-west-2",
)

message = client.messages.create(
    model="global.anthropic.claude-opus-4-6-v1",
    max_tokens=256,
    messages=[{"role": "user", "content": "Hello, world"}],
)
print(message.content)
```

`aws_session_token` is for temporary credentials, and `aws_region` chooses the AWS region that receives the request. Install the SDK with `pip install -U "anthropic[bedrock]<2"` for this model: the latest SDK defaults to API version `2026-10-21`, which models numbered 4.6 or lower don't support on Bedrock.